**Claude Code said my file "is on a network share" and wouldn't publish it. What sets that off?**

That refusal comes up when Claude tries to publish an artifact from a file whose path names a network host. Two kinds of path trigger it. On Windows, it is a `\\server\share` path that isn't under a mapped network drive you passed at launch with `--add-dir`. On macOS or Linux, it is an automount path such as `/net/<host>/page.html`. Claude Code neither reads nor publishes the file, and the Artifact tool result shows:

```text
Not published: that file is on a network share. Publish a file from this session's folders instead.
```

If you need that exact file, copy it into a folder on a local disk and ask Claude again.